**Picked my hillclimb back up after a break, and it's chasing accuracy again when we wanted lower spend. What went wrong?**

Most likely the goal was never written to `_state.json`, the file where a `/claude-api hillclimb` run on your Claude app keeps its state. Without a saved goal, a resumed session can silently revert to climbing the score. For cutting cost while keeping accuracy, the entry looks like this:

```json
"approve_each_round": false,
"goal": {"target": "cost_usd", "direction": "lower", "hold": ["accuracy"]}
```

Here `target` is the metric being optimized, `direction` says which way it should move, and `hold` lists the metric to keep within noise of baseline. Save it as soon as the goal is agreed, and check that `cost_usd` is also in `perf_fields`.